A Claude Code user who wants Claude to ask questions during a session needs Claude's question and plan tools to stay available. One setting removes those tools as a side effect: the one that denies tool calls awaiting approval so that an unattended session's turn can continue. Anthropic's advice for anyone who wants Claude to ask is to keep that setting, `permissions.denyInsteadOfPrompting`, turned off.